**If one of my Java classes holds instances of other classes as fields, does Claude's structured output merge everything into one level?**

It doesn't. With the Claude Java SDK, composition (a class whose fields are other classes) gives you nested JSON. Structured outputs follow the schema derived from your class, so each composed field becomes its own object under the field's name. Take these classes:

```java
static class A {
    public String a;
}

static class B {
    public String b;
}

static class Composed {
    public A composedA;
    public B composedB;
}
```

A schema derived from `Composed` leads to output shaped like this:

```json
{
  "composedA": { "a": "hello" },
  "composedB": { "b": "world" }
}
```

For a flat object with shared structure, use inheritance, which puts base and subclass properties side by side.